The log-email example of the crm-autopilot skill, in Anthropic's small-business plugin, lists four things that make it the happy path for logging a thread to a HubSpot deal. There is a single unambiguous deal association, so no fuzzy match is needed. The contact already existed, so there is no creation flow. The thread subject is descriptive and usable as-is for the activity title. The summary focuses on decisions and numbers rather than the full thread transcript.